Preprints in her subfield appear faster than Nadia, an immunologist, can skim them. She wants a weekly digest, and the Claude Academy course AI Fluency for Scientists (beta) has her begin by doing the work once in a Claude chat. Her opening prompt:

```
What are the most interesting things that have come out in the past week related to my line of work? Include news, new papers and preprints. Give me a link and a date for each one.
```

She then gives feedback, such as "I already knew about these" or "this one is outside my area." Staying in the same chat, she asks what else she might not think to look up but should keep tabs on. Last, she requests one idea for something she might do differently in her work, and tells Claude what would make it more helpful. This chat later becomes a reusable skill.